**Questions and Answers: Monitoring and Paired Tools in the Bloomberg Law Plugin**

*What is the plugin, and what does it connect?*
Bloomberg Law is a Claude marketplace plugin that links Claude with Bloomberg Law MCP. Its tagline reads "Legal intelligence powered by Bloomberg AI."

*How many tools does it list?*
It lists 17. All of them share the prefix `BLAW__docket_`, a reference to dockets, the records that courts keep of cases and filings.

*How does it support case monitoring?*
Matters can be monitored with alerts and tracks. Each has a matching pair of tools. Alerts have `BLAW__docket_preview_alert_creation` and `BLAW__docket_execute_alert_creation`. Tracks have `BLAW__docket_preview_track_creation` and `BLAW__docket_execute_track_creation`.

*Are there other preview and execute pairs?*
Two more exist, for a total of four. Filing requests are covered by `BLAW__docket_preview_filing_request` and `BLAW__docket_execute_filing_request`, and docket updates by `BLAW__docket_preview_update_dockets` and `BLAW__docket_execute_update_dockets`.

*What share of the tool set do the pairs make up?*
Four pairs amount to eight tools, which leaves nine of the 17 outside the preview and execute pattern. No preview tool lacks an execute counterpart, and no execute tool lacks a preview counterpart.

*What can users do besides monitor matters?*
The marketplace listing also says that users can retrieve docket details and filing information, and that they can surface litigation insights.